**Slack says apps can't be added to this channel**

Some Slack channels refuse apps. If you try to bring in Claude and Slack reports that apps can't be added, you're in a guest-restricted channel or a Slack Connect channel (shared with another company). The suggested way forward for a Claude Tag user is to switch to an internal channel. This refusal appears in response to the `/invite @Claude` command typed in the channel's message box.